**What a hand-written worker must do for custom tools**

Many teams serving custom tools in a Claude Managed Agents self-hosted sandbox (beta) can rely on `EnvironmentWorker`, the SDK class that accepts custom tools next to the built-in toolset through its `tools` factory (`ToolsFunc` in Go). That class ships in three SDKs only: Python, TypeScript and Go. And on Claude Models on Google Cloud (Anthropic managed), you write the worker yourself. This specification lists what such a worker owes the session.

**Requirement 1: complete the event exchange.** A custom tool is run by your code. The agent signals a call by emitting `agent.custom_tool_use`, then waits until a matching `user.custom_tool_result` arrives. Your worker sends each custom tool's result as that second event.

**Requirement 2: use the right credentials.** A self-hosted worker ordinarily posts results on the authority of the environment key. On Claude Models on Google Cloud (Anthropic managed), the worker authenticates with Google Cloud credentials instead.

**Requirement 3: respect permission outcomes.** Each custom tool call has a permission outcome. The SDK worker acts on it in certain SDK versions, and a worker of your own should act on it as well.

| Situation | Worker | Credential | Permission outcomes |
|---|---|---|---|
| Python, TypeScript or Go SDK worker | `EnvironmentWorker` | Environment key | Handled by the worker in certain SDK versions |
| Claude Models on Google Cloud (Anthropic managed) | Written by you | Google Cloud credentials | Your code should act on them |